# Design note: the chat window for an agent with async tools

Our chat front end drives Claude Managed Agents sessions (beta, header `managed-agents-2026-04-01`) created with async tools. In such sessions the agent calls tools from short scripts and keeps working while the calls are open. Five interface decisions follow.

**The input box stays enabled.** The old interface held messages back at `requires_action`, the idle state in which calls wait on the client. The new one sends each message immediately, even with tool calls open.

**The status badge makes no promise.** We drop the label "paused until you answer everything". A thread can leave `requires_action` and return to `running` after only some answers, or with nothing from us.

**The approval panel warns about the shell.** When a `bash` call needs confirmation, the agent's other work goes on, and the shell's state can change during the wait. The panel tells reviewers that the shell may no longer be as it was when the agent made the call.

**The error banner has three inputs.** To report a refusal or a failed turn, it reads `stop_reason`, reads `stop_details` on idle events, and listens for `session.error` events. The first input alone isn't sufficient with async tools.

**The transcript tolerates gaps.** We can't count on an `agent.message` event for all of the agent's text, so no logic blocks while waiting for one. Gaps in our connection get separate handling. After a dropped stream, the backend goes through the earlier events instead of skipping them, because the agent may have made calls while we were away and those calls still need answers.